Given a model alias in a configuration file, how does a program find the canonical Claude model ID that it stands for? The Claude API can resolve it. The same interface also lists the models that are available and confirms whether a model ID is valid. Developers could call it with no beta header beginning December 17, 2024, and it is called the Models API.